**Q: OnePay with Claude: which summary tools?**

Five tools in the OnePay integration's Claude marketplace listing have names ending in `_summary`:

```
get_credit_card_summary
get_pay_later_summary
get_invest_summary
get_crypto_summary
get_rewards_summary
```

Four of them match OnePay account types that the listing names, namely Credit Card, Pay Later, Invest, and Crypto, and the fifth is named for rewards. Banking is the one account type without a tool named as a summary in the list of 20; the tool that carries the banking name is `get_banking_transactions`.